**Q: How do I close the help menu in Claude Code? And what's the action name if I want another key?**

Press Escape. It is the default key for `help:dismiss`, the action that closes the help menu. The action is in the `Help` context, which applies while the help menu is visible.

To add another key, run `/keybindings` to open `~/.claude/keybindings.json` and put the binding in a `Help` block. This one makes `q` close the menu:

```json
{
  "bindings": [
    {
      "context": "Help",
      "bindings": {
        "q": "help:dismiss"
      }
    }
  ]
}
```

Claude Code detects changes to the file automatically, so the new key works without restarting.